**Q: Is there an API call that gives me all the access-control groups in our Anthropic org? We're on Claude Enterprise.**

Yes. The Claude API has a List RBAC Groups endpoint for this, where RBAC stands for role-based access control. Send a `GET` request to `/v1/organizations/rbac_groups` and it returns the RBAC Groups in your Claude Enterprise tenant.

Your plan qualifies, but the restriction is worth knowing if you maintain tooling for several organizations: the RBAC Groups API is available to Claude Enterprise organizations only. An organization that isn't on Claude Enterprise can't use it. The groups come back in pages, so a tenant with many groups may take more than one request to read in full.